`pd.concat` is the pandas call that finishes `download_and_combine_parquet_files`, the Python loader in the Claude Cookbook tutorial "How to build a RAG system using Claude and MongoDB" (March 6, 2024). It merges the list `all_dataframes`, one DataFrame per downloaded Parquet file, and `ignore_index=True` reindexes the result. When the list is empty, the function prints a message and returns `None`.

```python
if all_dataframes:
    combined_df = pd.concat(all_dataframes, ignore_index=True)
    return combined_df
else:
    print("No dataframes to concatenate.")
    return None
```